# Questions and answers on the Clinical Trial Forecast simulation brief

**What is the simulation brief?**
It is the prompt file `prompts/sim_brief.md` in the Clinical Trial Forecast skill, which lives in the anthropics/life-sciences GitHub repository. The skill returns a probability of success for a registered trial, a cited report and the simulation model behind the number. The brief instructs the agent that builds that model.

**Is the brief written for one particular trial?**
No. It is a template with seven placeholders. `{{target_description}}` is the model to build and `{{success_definition}}` defines technical success. The project line holds `{{indication}}`, `{{asset}}`, `{{goal}}` for the report goal and `{{decision}}`. The number of simulations is `{{n_sims}}`.

**How should the code be organized?**
The brief asks that every function in the simulation script, `simulate.py`, be short. Each one takes its name from the job it performs in the trial. Four sample names are given:

```
sample_epistemic
simulate_trial
analyze_trial
program_success
```

The brief follows these names with an ellipsis, so they illustrate the naming style and are not a complete list.

**Which tool draws the figures, and where do they go?**
The figures are produced with matplotlib and delivered as `figures/*.png`.

**What makes a figure acceptable?**
Three further conditions apply. A figure presents a single idea, which means that two ideas call for two figures. Its axes are labelled, and the labels give units. Its title states the takeaway, so a title that only names the plotted quantity would not meet the brief.